**Fast mode for Claude Opus 5.5**

Fast mode for Claude Opus 5.5 left research preview on October 15, 2026. Three things changed on the Claude API with that release. Developers no longer have to request access. Requests to Claude Opus 5.5 no longer require the `fast-mode-2026-02-01` beta header, although requests that still include it keep working. The model also gained a default fast mode rate limit in the Start, Build, and Scale usage tiers. These changes apply to Claude Opus 5.5 and do not extend to Claude Opus 5 or Claude Opus 4.8.